A user returning to an overnight agent run reads the last message with no knowledge of what came before. That message should open with one sentence on what happened, explain any requests as if new, and drop the vocabulary built up during the work unless it is reintroduced. Wording such as the following, excerpted from the communication-style addendum for Claude Fable 5, asks for this while still permitting shorthand between tool calls:

```text
Write complete sentences. Spell out terms. Don't use arrow chains, hyphen-stacked compounds, or labels you made up earlier. When you mention files, commits, flags, or other identifiers, give each one its own plain-language clause. Open with the outcome: one sentence on what happened or what you found. Then the supporting detail. If you have to choose between short and clear, choose clear.
```